**Recovering from a transport-stream abort in a long session**

During a long-running session, the transport stream to an MCP (Model Context Protocol) server can abort. Release 0.2.119 of the Claude Agent SDK for TypeScript added recovery for that event, so that the SDK session connects to the server again. The change was made for one category of server, the MCP servers proxied through claude.ai.